**Q: Size limits for plugin uploads in Claude for Government?**

Three numbers apply on the **Plugins** card. A skill or a single plugin package can be up to 10 MB as uploaded. A marketplace archive, meaning one file that holds several plugins, can be up to 15 MB. A plugin package can hold up to 50 MB of uncompressed content.

The 50 MB cap applies whether you upload the plugin package on its own or inside a marketplace archive, so bundling a plugin with others doesn't raise it. A package that compresses well can fit under the 10 MB upload limit and still exceed the 50 MB limit on uncompressed content, so check both sizes before you upload.